A university observatory wants its image-calibration agent to work on the computers beside the telescope. A graduate student has started writing a worker process from scratch in Python, while a colleague may redo it in Go and the web team prefers TypeScript.

All three SDKs already ship a worker class for self-hosted environments in Claude Managed Agents (beta). Its name is `EnvironmentWorker` in each language, and only the import location differs:

| Language | Import from |
| --- | --- |
| Python | `anthropic.lib.environments` |
| TypeScript | `@anthropic-ai/sdk/helpers/beta/environments` |
| Go | `anthropic-sdk-go/v2/lib/environments` |

The student's Python import is one line:

```python
from anthropic.lib.environments import EnvironmentWorker
```

She can also obtain the same class from the client, because `client.beta.environments.work.worker(...)` is a factory that returns an `EnvironmentWorker`.